Only `messages` changes between the two requests of this Claude API weather lookup with adaptive thinking, so the shared settings sit in one dictionary. In the first reply, Claude Opus 5.6 requests `get_weather`, possibly after thinking. The second reply, `continuation`, holds the final answer in its `text` blocks. Each request is a `client.messages.create` call in the Anthropic Python SDK.

```python
import anthropic

client = anthropic.Anthropic()

weather_tool = {
    "name": "get_weather",
    "description": "Get the current weather for a location.",
    "input_schema": {
        "type": "object",
        "properties": {"location": {"type": "string", "description": "The city name."}},
        "required": ["location"],
    },
}

settings = {
    "model": "claude-opus-5-6",
    "max_tokens": 16000,
    "thinking": {"type": "adaptive", "display": "summarized"},
    "tools": [weather_tool],
}
messages = [{"role": "user", "content": "What's the weather in Paris?"}]

response = client.messages.create(**settings, messages=messages)

tool_results = [
    {"type": "tool_result", "tool_use_id": block.id, "content": "Current temperature: 72°F"}
    for block in response.content
    if block.type == "tool_use"
]
messages.append({"role": "assistant", "content": response.content})
messages.append({"role": "user", "content": tool_results})

continuation = client.messages.create(**settings, messages=messages)

for block in continuation.content:
    if block.type == "text":
        print(block.text)
```